Picking the model for a live chat in Bengali and Swahili involves three questions: how good the replies are in those languages, how much they cost, and how quickly they arrive. Balancing the first against the other two is the purpose of comparing Claude model tiers, such as Claude Opus 5.6, Claude Sonnet 5.6 and Claude Haiku 5.5, in the Models overview. Published Global-MMLU percentages are relative to each model's own English score, so they compare languages within one model and should not be used to rank models.